The Meeting SDK bot flow in the Zoom plugin's Meeting SDK Bot (Linux) guide has five stages:

1. Pre-join REST API calls, which fetch the meeting schedule and a token.
2. Joining with retry.
3. Starting raw recording.
4. Processing media streams, both audio and video.
5. Mid-meeting connection monitoring, which detects disconnections and retries.

The Zoom plugin is a partner-built Claude plugin in anthropics/knowledge-work-plugins.